**Keeping Claude away from a managed server's resources**

Shutting Claude out of the documents and other resources that a managed MCP server offers can't be done tool by tool. In Claude Desktop on 3P, a block on a named tool removes that tool and does nothing to resources. Since Claude can list and read resources from version 20.24353.0, the change belongs in place before devices reach that version. The administrator lists every tool Claude may still use, by name, as `"ask"` or `"allow"`, and puts the block on the one entry that reaches resources: `"*"` in the `toolPolicy` of the server's `managedMcpServers` entry.

```json
"toolPolicy": {
  "chat_message_search": "ask",
  "*": "blocked"
}
```